**I'm writing an inventory of our Claude endpoints and their data handling status. What should the row for browser use say?**

List the endpoint as `/v1/messages` with the `browser` toolset. That means a Messages API request whose `tools` array declares the browser use tool, which lets Claude work with webpages in a browser you run:

```json
{"tools": [{"type": "browser_toolset_20260801"}]}
```

Two statuses belong in that row. For zero data retention (ZDR), such requests are eligible, with restrictions that apply to Covered Models. For HIPAA, they are not eligible: the tool isn't covered under HIPAA readiness, although requests that include it are not blocked. You can also note that the tool is client-side, so Anthropic doesn't run the browser actions.